**Async tools and the `compaction` parameter**

Async tools in the Claude API can produce a `tool_result` block that has `status: "running"`. Any request that sets `compaction`, the parameter for on-demand compaction (beta, header `compact-2026-09-04`), returns a 400 error when its `messages` contain a block with that status. The condition is the block's presence in `messages`, so the error persists for as long as the block stays there, including after the tool has finished its work.